Rafael wants to watch for new support tickets from a helpdesk MCP server, but he doesn't know which arguments the subscription takes, what a notification will contain, or how it can reach him.

The subscribe form in the Events tab of the MCP Inspector web client lays this out. The tab appears only on a modern-era connection to a server declaring the Events extension (`io.modelcontextprotocol/events`). For an event type, the form shows its input and payload schemas, the headers its requests carry, and an argument form. A delivery-mode picker offers poll, push or webhook, limited to the modes that type supports, followed by the chosen mode's options.

Rafael fills it in and clicks **Subscribe**. Whenever the form matches a subscription that is already running, that button reads **Unsubscribe** instead.